**Two maintenance duties in the Anthropic TypeScript SDK: shadow unions and vendored code**

The origin of vendored code in the Anthropic TypeScript SDK, along with any local changes to it, is written down in `src/_vendor/<name>/README.md`. A separate duty arises when the spec gains a union member. Any hand-written union that shadows the generated union must be updated as well. The CLAUDE.md of anthropics/anthropic-sdk-typescript names one such union, `TracksToolInput`.